**Q: To add one tool to my Claude Managed Agents agent, I just send that tool in `tools` and it gets appended to the existing list. Correct?**

A: That would replace the whole list. On an agent update, the array fields `tools`, `mcp_servers` and `skills` are fully replaced, so the update has to include every tool you want to keep. Omit one of these fields to preserve it, or send `null` or `[]` to clear it. Other fields follow different rules. Omitted fields are preserved, and scalars are replaced. `system` and `description` can be cleared with `null`, while `model` and `name` are mandatory. `metadata` is the field that merges: it does so per key, and setting a key to `null` deletes it.